Models, approved Model Context Protocol (MCP) servers, and tool-level permissions are among the items a security or compliance team would list when taking stock of a Claude Enterprise environment. Snyk builds that full inventory from the Claude Compliance API and shows it in the same platform where the team governs its other systems.